The `refresh_token` grant renews a customer's OAuth tokens in Claude Platform Linked billing (beta). No SDK covers `auth.claude.com`, so this Python call uses `httpx2`, which comes with the Anthropic SDK. The client assertion is a JWT from your identity provider for your app's **Expected audience**, read here from a file. The call has no failure handling.

```python
import os
from pathlib import Path

import httpx2

assertion_file = Path(os.environ["CLIENT_ASSERTION_FILE"])

response = httpx2.post(
    "https://auth.claude.com/v1/oauth/token",
    json={
        "grant_type": "refresh_token",
        "refresh_token": refresh_token,
        "client_id": "clid_01ABcDeFgHiJkLmNoPqRsTuV",
        "client_assertion_type": "urn:ietf:params:oauth:client-assertion-type:jwt-bearer",
        "client_assertion": assertion_file.read_text().strip(),
    },
    timeout=10,
)
```